# Questions and answers on Claude for Legal: outputs, files and deployment

Claude for Legal is Anthropic's `claude-for-legal` repository of legal plugins.

**Which skills return tracked changes in the Claude for Word sidebar?**
All the contract-touching ones are authored to do so: `privacy-legal:dpa-review`, `ip-legal:ip-clause-review`, `ai-governance-legal:vendor-ai-review`, `commercial-legal:amendment-history`, the diligence extraction in `corporate-legal`, and `commercial-legal:review`, which covers vendor agreements, NDAs and SaaS subscriptions.

**What do the Excel-facing skills write?**
A renewal register sorted by cancel-by date comes from `commercial-legal:renewal-tracker`, and a compliance register with deadline columns from `corporate-legal:entity-compliance`. For an element-by-element claim chart with citation columns, use `litigation-legal:claim-chart`. The multi-sheet `.xlsx` with a sources sheet is the work of `corporate-legal:tabular-review`.

**How does a team get its own house style into the output?**
It can place terminology, house style and branded templates in the plugin's `CLAUDE.md` and `references/`. It can also fork a skill, a markdown file under `skills/`, and edit the steps, gates or output format.

**Will a plugin update erase the practice profile?**
No. The profile, which the cold-start interview writes and the other skills read, survives updates at `~/.claude/plugins/config/claude-for-legal/<plugin>/CLAUDE.md`. Direct edits suit small fixes such as a wrong escalation threshold, a new integration or a policy update. A material shift, such as a new jurisdiction, a new contract lifecycle management system (CLM) or a new policy, is the time to run `/<plugin>:cold-start-interview` again.

**What should IT admins use to deploy the Claude for Microsoft 365 add-in against their own cloud?**
Admins who use Bedrock, Vertex AI or an internal gateway rather than Anthropic's API are directed to the separate `claude-for-msft-365-install` tooling in the anthropics/financial-services GitHub repository.